A site reliability engineer is deciding whether Claude could help during releases, and he wants to know exactly which deployment operations would be on hand rather than guess from a description.

The CircleCI connector, served by the CircleCI MCP Server that CircleCI hosts, lists seven deployment tools. Components are covered by `get_deploy_component`, `list_deploy_components` and `list_deploy_component_versions`. Environments are covered by `get_deploy_environment` and `list_deploy_environments`. A further tool, `list_deployments`, concerns the deployments themselves, and `rollback_deploy_component` concerns rolling a component back. The listing names managing releases and rollbacks, and checking component versions across a fleet, among the connector's uses, and the engineer would carry out that work by asking Claude in conversation.